While building an internal dashboard for a university's research computing team, Mei-Ling needed to display how the organization's central Claude Code settings were set up. She wondered how many cases her display logic had to handle for the mode.

In the beta Claude API, the answer is two. The type `BetaClaudeCodeManagedSettingsMode` represents an organization's Claude Code managed settings mode, and it is defined as a choice between two types:

```
BetaClaudeCodeManagedSettingsMode = BetaClaudeCodeManagedSettingsOrganizationMode or BetaClaudeCodeManagedSettingsRBACGroupsMode
```

A value of this type is either `BetaClaudeCodeManagedSettingsOrganizationMode` or `BetaClaudeCodeManagedSettingsRBACGroupsMode`, with RBAC standing for role-based access control. Mei-Ling's dashboard therefore needed one branch for the organization mode and one for the RBAC groups mode. To learn which mode her organization used, she could call `GET /v1/organizations/claude_code/managed_settings/configuration`, which retrieves the mode along with the RBAC Group order.